**Two of my teammates hit confusing Claude Code errors. One on a Mac saw `sandbox_apply: Operation not permitted`, and one on Amazon Bedrock saw "model identifier is invalid". Do newer versions explain these better?**

Claude Code 2.1.333 made both messages clearer. When macOS refuses to start Claude Code's sandbox with `sandbox_apply: Operation not permitted`, the error now names the likely cause, which is another sandbox. That cause is given as likely rather than certain.

On Amazon Bedrock, the improvement applies when Claude Code can't confirm a region prefix such as `eu.`. In that case the "model identifier is invalid" error now says so and explains how to fix it.